Settings for the Linear bridge used to be read from `.env.local`, back when the code was part of the claude-cookbooks repository. That file is no longer the one consulted. People who configured the old version should know that the Linear × Claude Managed Agents example, in its new home in claude-quickstarts, takes its configuration from a file with a shorter name:

```
.env
```